An agent that reconciles a used bookstore's listings reads batch after batch of records. Its developer wants it to judge for itself whether another batch will fit in the conversation.

That ability is context awareness: the model tracks its remaining context window, its "token budget," throughout a conversation and manages tasks against the space that is left. Just two models have it, Claude Sonnet 4.5 and Claude Haiku 4.5.

Availability narrows the choice. Claude Sonnet 4.5 is retired on Anthropic-operated platforms, while partner-operated platforms set their own retirement schedules. A developer building on an Anthropic-operated platform would therefore pick Claude Haiku 4.5 for this behavior.

The memory tool pairs well with context awareness for managing context transitions, such as the point where the bookstore agent nears its limit and must continue in a new window.